A developer at a car-rental company assumed that once the private link to the fleet system was up, logging in was handled too. But the fleet MCP server expects a bearer token, and he hasn't supplied one anywhere.

An MCP tunnel (research preview on Claude Platform) carries traffic to the upstream MCP server, meaning the server in his network, without authenticating to it. A server that requires OAuth or a bearer token needs a credential stored in a vault.

In the Claude Console's **Create session** dialog box for Claude Managed Agents, the server's card tells him what to do. If it shows **Connect**, he clicks it and saves a credential in a vault. If it shows **Needs vault**, he goes to **Credential vaults** and adds a vault holding a credential for the URL on the **Resolves to** line. For a server that requires no authentication, both prompts can be ignored.